"Will it even be able to read the footer?" asked Tomasz, who produces event banners for a conference company. The problems he needs to catch are tiny: a copyright line along the bottom edge, last year's logo that differs only slightly from this year's, a color code printed in a style guide. He had been zooming in on each banner by hand because he doubted an AI model could see that much.

Claude Opus 5.5 fits this job because it reads images at high resolution, up to 2,576 pixels on the long edge. At that size the small details that decide a match, such as a hex color value, a logo version or a line of legal text, come through clearly. Tomasz can give Opus 5.5 his banners along with the written rules and ask it to flag any banner where those details differ.